**What shape does Claude's to-do list have in the TypeScript Agent SDK? I'm logging tool calls and want to draw a little progress checklist from them.**

When Claude tracks progress with the `TodoWrite` tool, which creates and manages a structured task list, its input matches the `TodoWriteInput` type:

```typescript
type TodoWriteInput = {
  todos: Array<{
    content: string;
    status: "pending" | "in_progress" | "completed";
    activeForm: string;
  }>;
};
```

Each item in `todos` carries all three fields, and `status` has exactly three possible values. Confirm that your session actually uses this tool. From SDK v0.3.268, task-tracking tools are on by default only for Claude Opus 4.7, Claude Sonnet 4.6, Claude Haiku 4.5 and earlier models, and other models need an opt-in. Where they are available, you get `TodoWrite` only with `CLAUDE_CODE_ENABLE_TASKS=0`; otherwise Claude Code supplies the four Task tools.